**Switching one Claude Desktop install from claude.ai to Claude for Government**

To move one machine's Claude Desktop from claude.ai to Claude for Government, the only value to enter is the bootstrap address; the remaining settings stay as they are. Start the app but do not sign in. Turn on Developer Mode under Help, then use the Developer menu to open the configuration window, where the address goes under Source before you apply the changes. That window is named Configure Third-Party Inference.